"The markers are right there, so it must be caching," says one of two engineers on a real-estate listing writer. Its Claude API calls carry `cache_control` markers on a long house-style prompt, yet first words arrive no sooner than last month.

Reading the code cannot settle the argument. A change of model, tools or request setting, or an edit to content already sent, can restart the prompt cache while the markers look fine. Whether caching works is confirmed from the usage data on responses, which shows whether calls are reading from the cache.

The engineers log usage for a run of requests. If cache reads are steady, caching is working and the wait comes from somewhere else. If reads have dropped and nothing visible explains it, Cache Diagnostics shows what changed.